`RawMessageStreamEvent`, the event type of a stream in the Claude API C# SDK, has six TryPick methods for picking out a specific kind of event: `TryPickStart`, `TryPickDelta`, `TryPickStop`, `TryPickContentBlockStart`, `TryPickContentBlockDelta` and `TryPickContentBlockStop`. The naming drops the `Message`/`Raw` prefix, which explains why the first three names are so short.

```csharp
if (streamEvent.TryPickContentBlockDelta(out var delta))
{
    // work with delta.Delta
}
```